**What happens to background work at exit**

Two kinds of background work can remain when a Python client for Claude Managed Agents reaches its end in a session with async tools (calls proceed alongside the agent's other work). One is a tool that is still executing, and it should complete first. The other is an approval prompt awaiting a reply, which shouldn't keep the process alive. The difference comes from how each `threading.Thread` is built: tool runners are ordinary non-daemon threads, while the threads that ask for approval are created with `daemon=True`.